**Q: I'm parsing the telemetry destination list from the Claude API and want the trace settings. What's inside the `traces` object?**

The example response for List Telemetry Destinations (`GET /v1/organizations/telemetry_destinations`) shows four fields in each destination's `traces` object: `content_mode`, `enabled`, `endpoint_url` and `max_content_bytes`. In that example, `content_mode` has the value `"metadata_only"`:

```json
"traces": {
  "content_mode": "metadata_only",
  "enabled": true,
  "endpoint_url": "endpoint_url",
  "max_content_bytes": 0
}
```

Two names can trip up a parser. The destination also has its own top-level `endpoint_url`, separate from `traces.endpoint_url`. There is also a second object named `traces` nested under `delivery_health`, which holds different fields.